A developer who already has working Claude API code and wants repeated context cached can have Claude Code make the change. Typing `/claude-api add prompt caching to this integration` invokes the Claude API skill bundled with Claude Code, and that single prompt is enough to add prompt caching to the code. If the goal is simply to avoid choosing cache breakpoint positions (the markers for where cached content ends), the other quick route is the feature called automatic caching, which places them on the developer's behalf.